**`include_archived` in `anthropic_service_accounts`**

`include_archived` is an optional Boolean argument of the `anthropic_service_accounts` data source in the Anthropic Terraform provider. It controls whether archived resources are included in the results. The default is false, so a configuration that omits the argument does not get archived service accounts in the `items` list. Setting it to true includes them.

```hcl
data "anthropic_service_accounts" "with_archived" {
  include_archived = true
}
```